The Claude Academy course "Introduction to Evals" uses code that calls the Claude API. One lesson carries a platform limit: "Evals in production" uses the Batch API, which isn't available on Amazon Bedrock or on Claude Models on Google Cloud (Google managed). Learners who reach Claude through either of those two platforms cannot use the Batch API there as that lesson does.